**What the banner said decides whether tokens get revoked**

A banner reading "This is a beta tunnel" exempts a compromised Claude Enterprise MCP tunnel from token revocation. Every other archived tunnel needs it, since archiving does not revoke anything. To reach the tunnel, the Owner switches **Status** to **All** on the **Tunnels** page and opens it. Should any revoke fail, the Owner tells the engineer. The credentials to revoke, one at a time, are those under **Connect tokens** and **Setup tokens**.